**Speaker notes in the Train the Trainer deck**

Speaker notes are a toggle in the deck of Claude Academy's AI Fluency for pK-12 Train the Trainer kit. When they are turned on, the facilitator guide appears right below the slide during the presentation. The guide shows the key points and the activity setup for each slide of the workshop.